Every AWS resource at a film production studio is created by scripts the team wrote itself. For the Claude assistant that breaks down screenplays, they need an Amazon S3 bucket connected to Anthropic, and they wonder what to model it on.

Customer-owned storage in Enterprise Frontier Safeguards (EFS, in beta) keeps a workspace's Sealed Safety Data in your own bucket, and custom tooling works from the CloudFormation template as the blueprint. In the Claude Console's **Connect storage** dialog, at **Create in AWS**, the team selects **CloudFormation** to download the template. They then select **Your own tooling** and note the external ID and the role ARNs.

Their scripts reproduce every setting in the template, since **Test setup** checks parts of the result against it. Each `${…}` placeholder gets the studio's own value, and the partition is `aws`.